Someone who makes a mistake, takes responsibility, apologizes to the people affected and learns from it is showing one of five example behaviors that make a community environment positive. The other four are empathy and kindness toward others; respect for differing opinions, viewpoints and experiences; giving and gracefully accepting constructive feedback; and attention to what is best for the overall community, not just for individuals. This list of examples comes from the Code of Conduct of the GitHub repository anthropics/claude-code-playground, which the Anthropic DevRel team maintains.